A math homework helper streams Claude's responses with thinking turned on, and its developer wants the reasoning in a side panel. She also notices a long, opaque string near the end of each reasoning block and wonders whether to display it.

The Claude Messages API streams a thinking block with two delta types. `thinking_delta` deltas carry the text of the block's `thinking` field, as far as the thinking display setting provides text. Just before `content_block_stop`, a `signature_delta` carries the signature that the API uses to verify the block's integrity:

```sse
event: content_block_delta
data: {"type": "content_block_delta", "index": 0, "delta": {"type": "thinking_delta", "thinking": "I need to find the GCD of 1071 and 462 using the Euclidean algorithm.\n\n1071 = 2 × 462 + 147"}}

event: content_block_delta
data: {"type": "content_block_delta", "index": 0, "delta": {"type": "signature_delta", "signature": "EqQBCgIYAhIM1gbcDa9GJwZA2b3hGgxBdjrkzLoky3dl1pkiMOYds..."}}
```

Her panel shows the `thinking` strings. The `signature` value is verification data, so it stays off the screen.